**Setting `EagerInputStreaming` on a tool runner's tool in Go**

My tools go to the streaming tool runner as a `[]anthropic.BetaTool`. I want `EagerInputStreaming` on one of them. Where does that field go?

**Answer:** It goes on a `BetaToolParam` that you also add to `params.Tools`, where `params` is the `BetaMessageNewParams` given to the Anthropic Go SDK's beta runner:

```go
runner := client.Beta.Messages.NewToolRunnerStreaming(tools, anthropic.BetaToolRunnerParams{BetaMessageNewParams: params, MaxIterations: 5})
```

Keep the tool in `tools` as before. Then build a `BetaToolParam` that has `EagerInputStreaming` set and that carries the values of the tool's `Name()`, `Description()` and `InputSchema()` methods, and put it in `params.Tools` before creating the runner. The tool thus appears in both places. Check the input inside the tool's handler too, since the runner doesn't validate it against the schema.